**Drilling down from all skills to a single version**

Exploring skills on Claude Platform can proceed in four read-only steps, each adding one path segment. Seeing which skills exist takes `GET /v1/skills`. Viewing the details of one takes `GET /v1/skills/{skill_id}`. Finding out which versions it has takes `GET /v1/skills/{skill_id}/versions`, and opening a particular version takes `GET /v1/skills/{skill_id}/versions/{version}`. The Claude Skills API names these operations ListSkills, GetSkill, ListVersions and GetVersion respectively. None of the four calls for a beta header, because the API is no longer in beta.